**Best of several tries, or one shot?**

Building a lesson-plan generator for a cooking school, a developer lets the Claude model try each job three times and keeps the best draft. They want to know whether Anthropic's GDPval figures were produced the same way.

They were not. GDPval is OpenAI's 2025 benchmark of knowledge-work deliverables graded against task rubrics. For its cost-and-intelligence guide, Anthropic ran 210 tasks from the released gold set on August 2, 2026, with one attempt per task. A Claude model graded the results, so absolute scores may differ from published ones.

A best-of-three pipeline is thus a different setup from the one measured, in both quality and spending. To line up a test with Anthropic's method, give each saved lesson-plan request a single attempt and score it against a written rubric.